# Why security scans should recur

Anthropic's AI-native SDLC playbook (August 21, 2026) describes a security scan as "a point-in-time statement about a codebase under a particular model." It argues that both halves of that statement age. Code changes every week, and each model generation finds vulnerabilities that its predecessor missed. Traditional practice treats scanning as an event before a release or audit. The playbook instead recommends a schedule with no human in the invocation path, with findings sent through the same gates as any other code change.

Claude Security is the hosted version of this practice. An organization connects a GitHub repository, and Claude Mythos 5 scans it on Anthropic's infrastructure. Findings are validated before reporting and rated for confidence, and suggested patches are reviewed and applied in Claude Code on the web. The organization does not need access to the model itself.

The playbook positions the product as an addition to static analysis and dependency scanning. Those deterministic checks remain in CI, while the model-driven scan covers context-dependent vulnerabilities that they are not built to find. The scan does not ship fixes, which reach production through the PR review gate and branch protection. Connected repositories, scan seats and the spend limit are set centrally, and the scan history records what was found, fixed and consciously accepted.

Two leading indicators track the practice: the share of connected repositories on a schedule, and the time from a reported finding to its patch entering PR review. Two lagging indicators track results. One sets vulnerabilities found by scheduled scans against those found in production or by external report. The other follows findings per scan on repositories scanned several times, a figure that should fall as fixes and evals accumulate.